**I'm adding my own tool to Anthropic's Computer Use Demo and hope to contribute it back. Which class do I build on, and what else is expected?**

Build on `BaseAnthropicTool`. The contributing guidelines for the Computer Use Demo in anthropics/claude-quickstarts say that all tools must inherit from it and implement the required methods. For a new tool, the guidelines give five steps:

1. Inherit from `BaseAnthropicTool`.
2. Implement the `__call__` and `to_params` methods.
3. Use an appropriate result type, which is `ToolResult`, `CLIResult` or `ToolFailure`.
4. Add comprehensive tests.
5. Document the parameters and return types.

A feature addition counts as a major change under the contribution policy, so the maintainers alone determine whether to accept it.